**Q: We set an effort level on our Managed Agents agent. If a session overrides only the model ID, does the effort setting come along?**

It does not. In Claude Managed Agents (beta), a `model` value inside `agent_with_overrides`, the per-session override object, replaces the agent's entire `model` object, and the agent's own `effort` isn't carried over. An override such as `{"id": "claude-sonnet-5-6"}` therefore runs the session at the default effort level of `claude-sonnet-5-6`.

To run at a specific level, set `effort` inside the override's `model` object, alongside `id`. Pick a level that the overriding model supports, because an unsupported level returns a 400 error.